**Q: I'm new to writing protocols. Once the retention period is over, can the site just shred the study files, or does the template in Anthropic's clinical-trial-protocol skill say something about that?**

It does address destruction. The `FDA-Clinical-Protocol-Template.md` file in the clinical-trial-protocol skill (anthropics/healthcare repository) asks the protocol writer to indicate whether permission is required before records are destroyed and, if so, from whom. For a trial under an Investigational New Drug (IND) or Investigational Device Exemption (IDE) application, the template says records should not be destroyed without the IND/IDE sponsor's agreement. It adds that pharmaceutical companies supplying unapproved products should be consulted.